A freelance designer is putting together a launch piece for a toy maker. The job calls for still pictures, moving footage, sound and a three-dimensional version of the toy, and he would prefer not to spread the work over four separate tools.

OpenArt covers those four kinds of generation together. It is an AI video agent platform whose agents are powered by Claude, and it gives access to image, video, audio and 3D models in one workspace. Its Claude Marketplace listing puts this under the heading "Use the leading models" and describes the models as "cutting-edge," which is the listing's own wording. For the designer, each of the four parts of the toy project has a matching type of model inside the same OpenArt workspace.